On a real-estate listing tool, an admin screen lets staff choose a model for one agent run. When the dropdown is left blank, the backend sends an empty value, and the run fails to start with a 400 error.

The backend uses Claude Managed Agents (beta) and creates each session, an agent instance within an environment, with an `agent_with_overrides` object. There, `null` means "clear this field," and `model` can never be cleared because a session always needs a model. Setting it to `null` returns a 400 `agent_model_required` error. Omitting the key makes the session inherit the agent version's model, so the Python fix is to add it only when a choice exists:

```python
override = {"type": "agent_with_overrides", "id": agent.id}
if chosen_model_id:
    override["model"] = {"id": chosen_model_id}

session = client.beta.sessions.create(
    agent=override,
    environment_id=environment.id,
)
```